The upload form of a stamp collectors' catalog rejects any scan whose file on disk exceeds 5 MB, and its developer treats that as enough protection before sending scans to Claude through Amazon Bedrock. The check measures the wrong thing.

For Claude vision in the Messages API on Amazon Bedrock and Amazon Bedrock (bedrock-runtime), the 5 MB per-image limit applies to the base64-encoded image. Base64 is the only image source those platforms accept, so the encoded data is what travels in the request body and what has to be compared with the limit. In Python:

```python
import base64

with open("stamp_scan.png", "rb") as f:
    image_data = base64.b64encode(f.read()).decode()

print(len(image_data))  # encoded size: compare this with 5 MB
```

When the encoded scan is over 5 MB, resize or crop it and encode again. A lower total request size also applies on both platforms.